Claude for Education, the university-sponsored Claude plan, works as a study aid, a productivity helper and a creative assistant. For studying, Claude creates practice questions, study guides and flashcards, explains complex concepts in simpler terms and gives step-by-step problem-solving explanations. Productivity uses include summarizing notes, creating to-do lists and study schedules, drafting emails to professors or classmates, and generating presentation outlines. Creative uses cover brainstorming project ideas, developing characters or storylines, giving feedback on creative writing, and generating metaphors or analogies. Claude should not complete assignments that a student is expected to do independently.